Before planning to turn on Enterprise Frontier Safeguards (EFS) in a customer's current workspace on Claude Platform, check whether one condition rules it out. For a linked workspace (one tied to a single customer's user profile) in this state, EFS can't be turned on, so the platform sets up another linked workspace for the same customer and shifts their traffic over. The condition is that the workspace is on Legacy zero data retention (Legacy ZDR).